Priya runs networking at a logistics firm whose forward proxy rejects any `CONNECT` aimed at a bare IP address. She wants sign-in traffic from her Claude apps gateway to pass through that proxy, but several internal services must stay listed in `NO_PROXY`.

Those entries rule out proxy-only egress, the mode in which the gateway sends hostnames to the proxy unresolved, because it requires `NO_PROXY` and `no_proxy` to be empty. The option that fits is connecting to the identity provider (IdP) by hostname, available in v2.1.331 or later. The gateway then hands the proxy the IdP's hostnames instead of IP addresses. Priya sets `oidc.use_proxy: true` in `gateway.yaml` and `CLAUDE_GATEWAY_IDP_CONNECT_BY_HOSTNAME=1` in the gateway's environment. Since the gateway stops checking what those names resolve to, her proxy has to refuse loopback, unspecified, link-local and cloud metadata addresses.